An agent that has paused for your input leaves a record of exactly what it needs. In Claude Managed Agents, a beta feature, that record is the most recent idle event. Request the session's events with three settings so that only this event comes back:

```text
types = session.status_idle
order = desc
limit = 1
```

Then check the returned event. A `stop_reason.type` of `requires_action` confirms that the session waits on you, and the events to answer are named in `stop_reason.event_ids`.